Small output limits carry a risk on Claude Haiku 5.5: the model's thinking draws on the same allowance as its reply, so the request can end before text begins. A developer can respond by lowering the effort level, which reduces thinking, or by enlarging the limit to leave space for it. The limit in question is the `max_tokens` request parameter, and a response that hit it reports `stop_reason: "max_tokens"`.